# Cloud sessions in Claude Code: where the work runs and how it is paced

Claude Code can do its work in two places. A local session runs on your own machine. A cloud session is a Claude Code session hosted on cloud infrastructure instead, and the code it works with comes from your GitHub repositories.

There are four entry points for starting a cloud session:

- Claude Desktop
- Claude Code on the web, at claude.ai/code
- Claude Mobile
- the terminal, using this command:

```
claude --cloud
```

The terminal entry point deserves attention, because typing a command in a terminal does not always mean that the work happens locally. With `claude --cloud`, the command is issued from your terminal, but the session itself runs in the cloud.

Location also changes the rhythm of the work. A local session in a terminal or editor is typically synchronous, meaning that you and Claude take turns. You make a request, wait for Claude to respond, review the changes and then make the next request. That loop gives you fine-grained control, and its cost is that it needs your attention the whole way through.

A cloud session supports asynchronous development, where the two sides do not wait on each other at every step. You hand over a larger task, Claude works on it independently, and you come back later to review the finished result. A developer who wants to check each edit as it is made is describing the synchronous pattern of a local session. A developer who wants to assign a sizeable piece of work and look at the outcome afterward is describing a cloud session.